A developer of a language-tutoring app is trying to switch on a beta Claude feature through Amazon Bedrock. She added the beta's name as an HTTP header and wonders why that isn't how her `bedrock-runtime` request should carry it.

The answer lies in which AWS API receives the call. On Bedrock's `bedrock-runtime` endpoint, both the Anthropic SDK and the `ant` command-line tool call the InvokeModel API. InvokeModel doesn't take betas from a header. It reads them from the `anthropic_beta` array in the request body.

A body that enables the `compact-2026-09-04` beta, which summarizes a conversation, looks like this:

```json
{
  "anthropic_version": "bedrock-2023-05-31",
  "anthropic_beta": ["compact-2026-09-04"],
  "max_tokens": 16000,
  "messages": [
    {"role": "user", "content": "Teach me three Spanish greetings."},
    {"role": "assistant", "content": "Hola, buenos días, buenas noches."},
    {"role": "user", "content": "Now three farewells."}
  ],
  "compaction": {"type": "summarize"}
}
```

With the Anthropic Python SDK, she passes `betas=[...]` to `client.beta.messages.create`, and the SDK places the value in the body.